"The tool returned the link, so the session has seen it" is an unsafe assumption in Claude Managed Agents (beta header `managed-agents-2026-04-01`) when async tools are in use. For web fetch, what matters here is whether an address counts as a URL that appeared in the session, and some routes carry no guarantee. A developer who needs the fetch can confirm that the address is expected and then put it in a `user.message`. The route that might not count is the result of a custom tool.